So that a later session can pick up a quote where an earlier one stopped, the Claude for Manufacturing quoting chain records its state on the Open work page. The intake form goes there with `open_questions` exactly as they were sent, the fields `paused_at_step` and `waiting_on` are set, and a line for the inquiry is added to the `## Open inquiries` block. Work then restarts from the step in `paused_at_step` rather than from the beginning. The skill that specifies this is `rfq-to-quote`.